**Planning a downgrade of self-hosted Claude Managed Agents. Can I use my everyday developer login to note down our `wag` credentials first?**

Only if that caller can read every vault. A `wag` credential is the vault entry that has your server get an MCP server token through workload authorization grants, a beta feature. Before rolling back an upgrade, save the API's record of each active `wag` credential, and do it with a caller that can read all vaults, such as an `admin`. The saved records matter because a restore can remove a `wag` credential, and on a release with grants you have to replace each one that is missing or changed. Take the records before the rollback begins.